Mei uses Claude Code in VS Code to refactor a mobile app, and Claude often hands parts of the job to sub-agents that run in the background. Their file reads and edits used to scroll through the chat and bury the main discussion. After an update the chat is quiet, and she wonders where those details went, because one helper's result looks odd.

The details are still available. Claude Code 2.1.304, released October 19, 2026, changed the VS Code extension so that a background sub-agent shows as one status line under its Agent card instead of streaming every step into the chat. The full transcript stays in `/tasks`. Mei can glance at the status line to follow progress, and to see what that sub-agent actually did she types:

```
/tasks
```